Several memory chores in Claude Code share one entry point. You can see where user-scope and project-scope files such as CLAUDE.md and CLAUDE.local.md live and open any of them in your editor. You can create a user or project CLAUDE.md that doesn't exist yet by picking its entry. Switching auto memory (Claude's self-written notes) on or off and opening the notes Claude has saved are available there as well. All of this is in the `/memory` command.